**`org_domain_verified` in Claude Enterprise audit logs**

The `org_domain_verified` event indicates that domain capture was verified for the organization. It appears in Claude audit logs, a feature of Enterprise organizations only. Its event info holds one field, `domain`, which is the domain that has been verified. The entity type is n/a, so the domain is found in the `event_info` column and isn't modeled as an entity. This event was added on 2024-09-04.